A front-end developer is building an admin screen that shows how Claude is configured in each of his company's Slack workspaces. Two cells in his table print unreadable object text, because he assumed every value was a plain string.

His data comes from List Slack Workspaces, the beta Claude Tag method of the Claude API (`GET /v1/organizations/claude_tag/slack_workspaces`). In Anthropic's example response, a workspace's `settings` object looks like this:

```json
{
  "enabled": true,
  "environment_id": "environment_id",
  "guest_policy": {"type": "allow"},
  "instructions": "instructions",
  "model": "model",
  "reply_mode": {"type": "automatic"}
}
```

`enabled` is a boolean, while `environment_id`, `instructions` and `model` are strings. `guest_policy` and `reply_mode` are objects, so he should display `guest_policy.type` and `reply_mode.type`. By default `settings` holds what the workspace itself stores. With `include_inherited=true` it holds what applies once the organization's Slack defaults are taken into account.